**Q: Let me check my understanding of the Blast Radius mod: `git reset --hard` and `git restore .` don't produce the same report, do they?**

You're right, the reports differ. When Claude Code's Blast Radius mod holds `git reset --hard`, it shows the files with uncommitted changes, taken from `git status --porcelain`, and adds the output of `git diff --shortstat`.

When it holds `git checkout -- .` or `git restore .`, it shows the files with unstaged changes. In all three cases the command waits while the report is on screen, and you choose Proceed to run it or Cancel to refuse it.